**Q: Does jailbreaking the model count as a Claude Security plugin vulnerability?**

No. The security policy of the Claude Security plugin for Claude Code lists the behavior of Claude models themselves, such as jailbreaks or harmful content, as out of scope. A plugin vulnerability is a flaw in the plugin's own code: its scripts, workflow, skills, agent definitions or hooks. A report about model behavior still has somewhere to go, because the policy notes that Anthropic's responsible disclosure channel routes those reports too. The current channel and its safe-harbor terms are at https://www.anthropic.com/responsible-disclosure-policy.